**Q: Just checking my understanding: in the initiating-coverage skill's report template, the market size discussion is meant to be a few paragraphs of prose plus a chart, correct?**

Correct. In the template that Anthropic ships with the initiating-coverage skill in the anthropics/financial-services repository, the Industry Definition & Market Size part asks for an industry overview of 2-3 paragraphs. Those paragraphs cover four topics: the industry's definition and scope, the current market size, historical growth rates, and key trends and drivers. The accompanying market size chart is a visual of market growth that starts with the historical period and continues through the projected one.